Four typical jobs belong to middleware in the Anthropic SDK, the hook that runs developer code before a request goes out and after its response comes back:

- logging
- custom retries
- request annotation
- a fallback model for requests that were declined

These are cross-cutting concerns, meaning that they apply across many API calls instead of belonging to a single one. The four are examples of what the hook is meant to handle.